# Questions and answers about Claude Code update problems

**Where can I see whether the last update worked?**
Run this in your shell:

```bash
claude doctor
```

It shows the result of the last update attempt that Claude Code recorded. The command goes further than `claude --version`: without opening a session, it prints read-only diagnostics on the installation and settings, covering install health, settings-file validation errors, and warnings paired with suggested fixes.

**My native installation downloaded an update. Why is my session still on the old version?**
Native installations check at startup and periodically during use, then download and install in the background. The update applies only when you next start Claude Code. Your configuration matters too, because you can follow a delayed stable release channel instead of receiving updates immediately, or disable auto-updates altogether.

**Claude Code showed a notice at startup about my npm global install. What does it mean?**
When the npm global directory isn't writable, an npm global install can't auto-update, and Claude Code says so at startup. The notice appears one time only. If you missed the details, `claude doctor` lists the fixes that are available.

**Claude Code announced an update, but the upgrade failed in my package manager. Why?**
Installations from Homebrew, WinGet, apt, dnf, and apk have a known issue: the notification may come before the package manager offers the new version. Wait, then try the upgrade again.

**Do Homebrew upgrades remove earlier versions?**
They do not. Old versions remain on disk, so run `brew cleanup` from time to time to recover the space.